The `report-template.md` file of the earnings-preview-beta skill, part of S&P Global's partner-built plugin in the anthropics/financial-services GitHub repository, defines the HTML report for a single-company earnings preview. The charts in that report are drawn with Chart.js. Its style rules set a target of 4-5 printed pages, with the appendix counted as additional. Arial Narrow is the font for the body, headings, tables and charts. Emojis are banned everywhere, including headings, tables, chart labels and body text, on the grounds that "This is a professional research document."